A marina's slip-booking agent has a driver that implements script execution, yet Claude can't use it. The developer wonders where the switch is.

In the beta browser toolset of the Claude Python and TypeScript SDKs, `javascript_exec` and `file_upload` are both off by default. Each is enabled through the constructor's `configs`, together with a `confirm` callable that approves or refuses calls. Enabling either one without `confirm` raises a configuration error.

```python
browser = MyBrowser(  # the marina's driver class
    backend,
    configs={"javascript_exec": {"enabled": True}},
    confirm=make_confirm(),  # the app's factory for a confirm callable
    url_policy=url_policy,
)
```

TypeScript writes `configs: { javascript_exec: { enabled: true } }`. There, `confirm: null` silences the error but is no shortcut: the SDK then refuses every call to any member. `javascript_exec` should be enabled only when egress rules limit outbound connections, and `file_upload` also needs a file policy.